**Total time went down but the first words show up later. Is that acceptable?**

*So I've been shortening how long my Claude app takes to finish a whole task, and one candidate does that nicely, except people now wait longer before anything appears. I thought faster meant faster everywhere.*

Latency metrics can move in opposite directions. Whole-task time runs until every model call and tool run has finished. Time to first visible output ends when the first text or tool call appears, after any thinking. A change can improve the one you're optimizing and worsen the other. For a second wait that you watch, Claude Code's `/claude-api latency-optimize` workflow assumes the worst acceptable value is no worse than today, and states that as an assumption. Your candidate falls outside that default unless you name a looser value.